**What goes in the body when I add a domain rule in Claude Tag?**

*I'm new to this API. I want to let Claude reach one site, and an error message mentioned a "Bundle Domain", which I don't recognize.*

"Bundle Domain" is the name that the API reference and error messages use for a domain entry, the rule you're adding. In the Claude Tag API (beta, Claude Enterprise organizations only), the request needs two objects, and both are required. `match` selects the requests that the rule applies to. `action` says what to do with them: `{"type": "allow"}` makes an allow entry, and `{"type": "block"}` makes a block entry.

```json
{
  "match": {"hosts": ["example.com"]},
  "action": {"type": "allow"}
}
```

Note that `action` is an object with a `type` field, not a bare string.